**What counts as JSON output from a Claude Code hook?**

*Can I print a status line before my JSON? And is an array OK?*

Neither works as JSON output. For a hook that isn't async, Claude Code treats stdout as JSON output only when it is a single JSON object with nothing around it except whitespace. The object may sit on one line or span several. Output that isn't wrapped in `{` and `}` is read as plain text, which covers a text line printed ahead of the object, a JSON array, and a quoted JSON string. A single block that opens with `{` and closes with `}` but isn't valid JSON is a parse failure instead. Several lines that are each valid JSON follow a separate rule.